A blank table of passes is not an acceptable result for a trademark knockout check, and neither is a clear problem that has been rationalized away. Every intrinsic bar, from generic through functional, needs its own written entry. Where Claude finds a problem, the entry is a specific flag plus a reason in one line; where it finds none, the entry reads "no issue identified." These reporting instructions are part of `/ip-legal:clearance`, the first-pass triage skill in Anthropic's claude-for-legal GitHub repository.